An internal-tools engineer named Lucía is designing a form that lets colleagues request new project areas in the company's Anthropic organization. Her mockup has a dropdown for where the area's data is stored, plus an edit button for moving it later.

Neither control matches how the Claude API works. In the Create Workspace request (`POST /v1/organizations/workspaces`), the storage location is `workspace_geo`, a field inside `data_residency` that names the geographic region for workspace data storage. Its only value is `"us"`, which is also what the Workspace gets when the field is omitted. The value is immutable after the Workspace is created.

```json
{
  "name": "Finance Tools",
  "data_residency": {"workspace_geo": "us"}
}
```

Lucía can drop the dropdown and the edit button. Her form can either send `"us"` explicitly, as above, or leave `workspace_geo` out.